**Q: Which agents ship with the Code Modernization plugin, and can I call one myself?**

The Code Modernization plugin for Claude Code has eight agents: `legacy-analyst`, `business-rules-extractor`, `architecture-critic`, `security-auditor`, `test-engineer`, `version-delta-analyst`, `uplift-migrator` and `scaffolder`. The plugin's commands invoke them, and you can also invoke them directly.

Two of the eight have a stated limit on where they write. `uplift-migrator` and `scaffolder` write only inside their own unit's directory.